To confirm that Claude Code really starts its processes through your organization's launcher script, look at the launch command it resolved and at whether the running background service matches that command. Two tools report this. Inside a session, the Self-exec entry of `/status` displays the command and flags a mismatch. From a shell, the command below gives identical information, and it keeps working after `CLAUDE_CODE_PROCESS_WRAPPER` has been unset, when the `/status` entry has disappeared:

```bash
claude daemon status
```

The variable takes effect in v2.1.208 or later and is ignored on Windows.